**"path escapes plugin directory" in Claude Code**

The "path escapes plugin directory" error means that one of a plugin's component paths leads outside the plugin directory, or that Claude Code couldn't confirm it is inside. That path is dropped while the rest of the plugin loads. When the path was declared in `plugin.json` or in the plugin's marketplace entry, the component name in the message, such as `commands` or `hooks`, identifies the declaring field:

```text
commands path escapes plugin directory: ./../shared.md
```

Output from `claude plugin` commands words it as `Path escapes plugin directory: ./../shared.md (commands)`.